When a Java project's file-upload code for the Claude API dates from the beta period of the Files API, it is due for migration. The target is plain `client.files()` in Anthropic Java SDK 2.56.0 or later, called without any beta header. The value to look for and remove from the older code is `files-api-2025-04-14`, the header that beta-era Files API requests carried.